**Q: What protects the data Anthropic gathers from Claude Agent SDK usage? Does my feedback end up training models?**

Anthropic has clear policies against using feedback for model training. For the Claude Agent SDK, "feedback" includes usage data such as code acceptance or rejections, associated conversation data, and what users submit through the `/bug` command.

That policy is one of several privacy safeguards Anthropic has implemented. Others include limited retention periods for sensitive information and restricted access to user session data.

For the full details, review these two documents:

- Commercial Terms of Service: https://www.anthropic.com/legal/commercial-terms
- Privacy Policy: https://www.anthropic.com/legal/privacy